The owner of a heating and cooling company looks at his October ad results, remembers how busy the phones were in July, and assumes something in his advertising has broken.

The ad-manager skill in Anthropic's Small Business plugin addresses this in its diagnostics reference, which says seasonality matters more than owners expect. Its own example matches his trade: "An HVAC account in a July heat wave is not the same account in October." A comparison across those two months mixes the effect of the season with the performance of the ads.

The reference therefore tells Claude to compare results to the same weeks last year when that data exists. For this owner, the useful comparison is this October against last October. If he only began advertising in spring and has no earlier year to compare with, Claude is told to say that the data does not exist.